Cutting arbitration research from hours down to minutes, while keeping the accuracy that a legal practice demands, is a claim that appears on a listing page in the Claude marketplace on claude.com. Jus Mundi makes the claim for its speed-focused offering there, which is named Jus AI by Jus Mundi (Light Mode).